**One check across an entire repository**

Tobias maintains a large logistics codebase and has to replace an old date library everywhere it appears. So far he has walked Claude Code through one folder at a time, waiting for each folder to finish before naming the next, and he gets little else done.

A dynamic workflow in Claude Code fits this job. It is a script that runs many subagents at once, and it is meant for work such as a large migration or a codebase-wide audit.

Tobias does not write the script himself. He describes the task, and Claude writes a script for that description. The workflow then runs in the background, so Tobias can keep working while the subagents handle the migration.